Priyanka is writing a parser for a research tools marketplace. For each end customer, the marketplace reads back a record of a policy statement and of how it was established. She needs to know which kinds of record can arrive and what to do with an unfamiliar one.

In the beta User Profiles API of the Claude API, this record is `BetaUserProfilePolicyAttestation`: a recorded policy attestation together with how the platform established it. It is a union of `BetaUserProfilePolicyAttestationListMatch`, `BetaUserProfilePolicyAttestationDefinition` and `BetaUserProfilePolicyAttestationUnspecified`, discriminated by `type`, whose values are `list`, `policy` or `unspecified`. More types may be added, so an unrecognized `type` should be treated as `unspecified`.

```python
def attestation_kind(type_value):
    if type_value in ("list", "policy", "unspecified"):
        return type_value
    return "unspecified"
```

Her parser branches on the result of this function instead of on the raw value.